**Porting an organization-management script from Python to another SDK**

Moving Claude Admin API code out of Python is a matter of respelling: each common operation keeps one shape across the SDK languages. Member listing shows the pattern, with Python's `client.beta.organization.users.list(limit=10)` becoming `client.beta.organization.users.list({ limit: 10 })` in TypeScript. TypeScript also writes sub-resources in camelCase, such as `apiKeys`. These accessors exist in SDK releases from August 26, 2026 onward.

The shortest operation to port first is the one that fetches details of the caller's organization, which Python names `retrieve()`:

```python
org = client.beta.organization.retrieve()
```